`platform = "aws"` (Claude Platform on AWS) and `platform = "google_cloud"` (Claude Models on Google Cloud, Anthropic managed) change how the beta Anthropic Terraform provider behaves in three ways. It refuses the `organization_id` and `profile` settings. It uses the cloud's credentials in place of Claude API credentials. Finally, fewer resources are available, and the Terraform provider docs give the details.